**Briefing: A First Look at ORTEX in the Claude Marketplace**

**What it is.** The Claude marketplace lists a plugin called ORTEX, made by the company of the same name. Its purpose is to make ORTEX's proprietary stock and financial data available inside Claude. The categories shown for it are Finance, APIs and Finances.

**Developer status.** The plugin holds the Verified developer tier. In the marketplace's terms, a Verified plugin comes from a developer whose identity Anthropic has verified.

**What is included.** A connector named Ortex connects to mcp.ortex.com. Two skills accompany it, `get-started` and `ortex-short-analysis`.

**Where a new user begins.** The `get-started` skill exists to introduce the plugin. It is meant for a user who has just added ORTEX, and also for one who asks what ORTEX can do, which data is available, or how to start using it. A newcomer's opening question about available data is an example of a request that this skill is written for.

**The headline data.** Short interest, meaning how heavily a stock is shorted, sits at the front of what the plugin offers. Related measures are the cost to borrow a stock, days to cover and the number of shares left to borrow. The plugin adds the ORTEX short score to this group.